**What compliance and data handling options exist on Claude Models on Google Cloud (Anthropic managed)?**

*I'm filling in a feature comparison. A list is fine.*

Six options are supported on Claude Models on Google Cloud (Anthropic managed), the Claude API that Anthropic runs and you reach through a Google Cloud project:

1. The Compliance API setting, found in the Claude Console
2. The Activity Feed, read through the API
3. The Safety Cases API, which is in beta
4. Customer-managed encryption keys (CMEK), using Google Cloud KMS keys
5. Zero data retention (ZDR), available on request
6. HIPAA readiness

For your comparison, record the qualifiers with each item. ZDR has to be requested, the Safety Cases API carries a beta label, and CMEK on this offering works with keys held in Google Cloud KMS.